A mid-conversation system message, in data handling terms, is a request-shape capability of the Claude Messages API. The developer places a `role: "system"` entry inside `messages`, and the request flows through the standard inference path. Once the response has been returned, nothing is stored server-side. This does not remove the caveat on the feature's zero data retention status, which is eligible with restrictions that apply to Covered Models.